The Claude Academy course "Introduction to Model Context Protocol" has learners build both an MCP client and an MCP server in one project. The client is the part that application code uses to communicate with the server and reach its functionality. Building both is a teaching choice, made only so that learners can see how the two work together. Most real-world Model Context Protocol (MCP) projects implement just one of them.